# Three reasons a photo-based chat grows in input tokens on Claude Haiku 5.5

Picture a plant-identification chat on the Messages API, where a user uploads photos and asks follow-up questions over many turns. After a move from Claude Haiku 4.5 to Claude Haiku 5.5, requests, responses and streaming events look the same, yet the input token figures rise. Three separate mechanisms contribute.

The first is text. Claude Haiku 5.5 shares its tokenizer with Claude 4.7 and later models, and that tokenizer produces approximately 30 percent more tokens than Claude Haiku 4.5's for identical input. The exact increase depends on the content. It shows in `usage` fields and in token counting results, and it means a fixed number of tokens holds less text.

The second is photos. Claude Haiku 4.5 and earlier Haiku models downscale an image once it passes 1,568 pixels on the long edge or 1,568 visual tokens, the standard tier. Claude Haiku 5.5 uses the high-resolution tier and downscales only past 2,576 pixels or 4,784 visual tokens. One 2,000 by 1,500 pixel photo uses about 2.5 times the visual tokens it did on Claude Haiku 4.5.

The third is retained reasoning. Claude Haiku 4.5 holds on to the thinking blocks of the latest turn only. Claude Haiku 5.5 keeps those of earlier turns in context too, so later turns in the chat carry more input. Thinking block clearing removes the older blocks.

An estimate built on Claude Haiku 4.5 counts is therefore out of date. Count representative prompts again with `model` set to `claude-haiku-5-5`, then apply Claude Haiku 5.5's own prices, which are higher for long prompts.